Nick Benyo, Software Engineer on Jamf's Enterprise AI and Automation team, told Anthropic what made Claude Cowork click for his team: "It stopped feeling like a chatbot and started feeling like a lightweight app framework." He named three pieces. A Claude skill can show a visible checklist that tracks progress through a multi-step process. The ask-question feature pauses and waits for real input. MCP integrations show up almost like a heads-up display. Benyo said each piece is useful alone, but together they give structure, interactivity and live context in one place.